**Which order should my `except` clauses go in for Claude API calls in Python?**

Go from specific to general. With the Anthropic Python SDK, catch named failures such as `BadRequestError` and `RateLimitError` first, then the general `anthropic.APIStatusError`, and finish with `anthropic.APIConnectionError` for network failures:

```python
try:
    response = client.messages.create(...)
except anthropic.BadRequestError as e:
    print(f"Bad request: {e.message}")
except anthropic.RateLimitError:
    print("Rate limited")
except anthropic.APIStatusError as e:
    if e.status_code >= 500:
        print(f"Server error ({e.status_code}). Retry later.")
    else:
        print(f"API error: {e.message}")
except anthropic.APIConnectionError:
    print("Network error. Check internet connection.")
```

Inside the `APIStatusError` branch, `e.status_code` decides the handling. A code of 500 or above is a server error to retry later. For any other code, read `e.message`.